**`act.email` is optional**

`act.email` carries the creating user's email address in the session token of a Claude Code self-hosted environment, the signed JWT in `CLAUDE_CODE_SESSION_ACCESS_TOKEN`. The field exists only when an address was recorded at session creation. A verifying service therefore shouldn't require it. Key identity on `act.sub`, the creator's `user:<id>` or `agent:<id>` subject, and read `act.email` when it is present if an address is needed. Self-hosted environments are in public beta on Team and Enterprise plans.